For Monday stand-up, a developer on a chess-coaching site wants a plain terminal printout: one line per day showing a workspace ID and how many tokens it used. A workspace is a division of a Claude Platform organization. She expected to write parsing code for the response.

With the Python SDK, the result of the Usage and Cost Analytics API call, which sits in the beta namespace, can be looped over directly:

```python
import anthropic

client = anthropic.Anthropic()

rows = client.beta.organization.analytics.usage.list(
    starting_at="2026-09-01T00:00:00Z",
    ending_at="2026-09-08T00:00:00Z",
    time_bucket_width="1d",
    workspace_ids=["wrkspc_01JwQvzr7rXLA5AGx3HKfFUJ"],
    group_by=["workspace_id"],
)

for row in rows:
    print(f"{row.starting_at} {row.group.workspace_id}: {row.usage.total_tokens}")
```

Each row supplies three values for the printout. `row.starting_at` is the start of the time bucket, `row.group.workspace_id` names the workspace that the row was grouped under, and `row.usage.total_tokens` is the token total.